**Q: Where do a Claude Code plugin's hooks go, and will enabling the plugin overwrite the hooks I already set up?**

A plugin defines its hooks in its `hooks/hooks.json` file. Alongside the `hooks` object, that file can carry a top-level `description` field, which is optional; a formatting plugin might set it to `"Automatic code formatting"`.

Your existing hooks are not replaced. When the plugin is enabled, Claude Code merges the plugin's hooks with your user hooks and your project hooks. To point a plugin hook at a script bundled with the plugin, use the `${CLAUDE_PLUGIN_ROOT}` placeholder, which resolves to the plugin's installation directory.